**Q: What does the asset-comps skill do first, and how is that step triggered?**

The asset-comps skill, in Anthropic's anthropics/life-sciences GitHub repository, opens with Phase 1, called Enumeration. That phase runs under either of two conditions: the file `progress.json` doesn't exist yet, or it exists and `current_phase == "enumeration"`.

The job of Enumeration is to find all potential competitors for the subject asset, meaning the drug whose competitive landscape is being studied. The instructions ask Claude to be exhaustive and state the trade-off directly: "it's better to include too many than to miss a key competitor." A borderline program therefore belongs on the list at this stage rather than being dropped early.